Imagine a platform's customer who is finished with Enterprise Frontier Safeguards (EFS) on Claude Platform but will be served with zero data retention (ZDR) from now on. The platform keeps sending that customer's user profile ID with their requests and doesn't remove the eligibility mark from the profile, because ZDR relies on that mark as well. What changes is the route. Unless the rules for stopping ZDR apply, the destination is the workspace for ZDR traffic.